# Choosing a messaging or phone number diagnostic in Telnyx AI

The Telnyx AI plugin, found in the Claude marketplace on claude.com, offers ten offline guides for troubleshooting Telnyx messaging, numbers, voice events and AI Assistants. It also compares sample configurations and interprets results about delivery, routing and indexing. Three of its skills are each labeled an "Offline Telnyx diagnostic" and are tied to a specific symptom or question, so the symptom decides which one applies.

**An application counted an accepted message as delivered.** Use `telnyx-messaging`. Its subject is SMS and MMS delivery evidence, and this miscount is the case it covers.

**A phone number turned up in an availability search, and its ownership is unclear.** Use `telnyx-numbers`. It deals with number availability and account ownership, and the question it addresses is "Does a phone number in an availability search belong to my account?"

**A portable number has not moved to the new carrier.** Use `telnyx-porting-in`. Its topic is inbound number porting, where porting means moving a phone number from one carrier to another.

Two of these skills involve phone numbers and are easy to confuse. The difference lies in what is being asked. A question about whether a number seen in a search is part of the user's account goes to `telnyx-numbers`, while a question about a number that is portable but has yet to reach its new carrier goes to `telnyx-porting-in`. A question about whether an SMS or MMS message was delivered belongs to neither and goes to `telnyx-messaging`.